**Q: I have one plugin in a local folder and another as a zip file. Can I load both into a single Claude Code session without installing them?**

Yes, with `--plugin-dir <path>`. The flag loads a plugin for one session from a directory or a `.zip` archive, and it can also load several plugins from a folder of plugins. Each flag takes exactly one path, so repeat it rather than listing paths after a single flag:

```bash
claude --plugin-dir ./my-plugin --plugin-dir ./other.zip
```

Neither plugin is installed, and both apply to that session only. If your administrator has turned on the managed `disableSideloadFlags` setting, Claude Code rejects the flag and exits `1` without starting.